**Size and columns of the visit schedule table in the clinical-trial-protocol skill?**

That table is the Schedule of Activities (SoA), Section 1.3 of the protocol generated by Anthropic's clinical-trial-protocol skill in the anthropics/healthcare repository. The skill specifies 15 columns and 20 rows.

The first column is Procedures, followed by Screening (Day -28 to -1) and Baseline/V1 (Day 1). Next come the Treatment Visits, numbered V2-N and shown with their timing and ± windows, and last are the Follow-up Visits, also with ± windows. A window is the number of days by which a visit may fall before or after its scheduled day. The rows hold the study procedures, grouped by category.